**Troubleshooting: the first content block isn't the tool call (Claude API, Python SDK)**

*Symptom.* A request to `client.messages.create` includes a `tools` list, and the response's `stop_reason` is `tool_use`. Code that treats the first item of `message.content` as the tool call finds text there instead of a tool name and input.

*Cause.* The stop reason `tool_use` signals that Claude wants a tool run before it answers, but the tool request need not come first in the content list. The Claude Cookbook calculator tool recipe (April 3, 2024), whose code sets the model to `claude-opus-4-1`, recorded this pattern for the question "What is 15910385 divided by 193053?" The response stopped with `tool_use` and held two blocks:

- A `text` block came first. It contained reasoning inside `<thinking>` tags, in which Claude judged the calculator to be the appropriate tool and checked that the required `expression` parameter was available.
- A `tool_use` block came second, holding the actual request.

*Fix.* Search by block type rather than by position, as the recipe does:

```python
if message.stop_reason == "tool_use":
    tool_use = next(block for block in message.content if block.type == "tool_use")
    tool_name = tool_use.name
    tool_input = tool_use.input
```

*Check.* The selected block should expose four fields. In the recorded division example they were:

| Field | Value |
|---|---|
| `type` | `tool_use` |
| `id` | `toolu_01BfnN4LKp7oPRgmRzWeYdBG` |
| `name` | `calculator` |
| `input` | `{'expression': '15910385 / 193053'}` |

The `name` tells the application which function to run, and `input` supplies its arguments.